**Q: I'm tweaking CSV parsing for a dataset I added to Anthropic's healthcare fraud-detection skill, and downloading it again for every attempt is slow. Can I test against what I already have? And what's left to do afterwards?**

Use the `--ingest-only` flag, where `<q>` is the quarter and `<name>` is the name of your `SOURCES` entry:

```
node scripts/fetch-reference.js <q> <name> --ingest-only
```

This tests the read_csv options against files that are already cached, without re-downloading them. The last step in the anthropics/healthcare procedure is documentation in two places: record the dataset's quirk in `scripts/CLAUDE.md`, and add its detector mapping to REFERENCE-DATA.md.